**Camera mode alongside Presentation mode in the Zoom Layers API**

Camera mode in the Zoom Layers API places an overlay on the user's own camera feed, while Presentation mode shows full-width participant video tiles using the `immersive` view and the `rectangle` cutout. According to the Layers API reference in the Zoom plugin of anthropics/knowledge-work-plugins, these two modes can run simultaneously. Each is started with its own options to `zoomSdk.runRenderingContext()`: `{ view: 'camera' }` for Camera, and `{ view: 'immersive', defaultCutout: 'rectangle' }` for Presentation.